To follow an agent's events as they happen, an application opens a stream. When estimating how many such requests fit in a minute, the relevant ceiling is 1,200 per organization, the same one that covers fetching a single resource or listing several. Claude Managed Agents, in beta, calls this group read endpoints, with retrieve, list and stream as examples. Create endpoints are limited separately at 300 requests per minute, and organization-level usage-tier rate limits and spend limits are enforced as well.